**Refactoring walkthrough: one sender for a Claude Managed Agents session in Go**

A Go program that drives a Managed Agents session (beta, Anthropic Go SDK) tends to repeat the same nested literal whenever it talks to the session. User messages and tool confirmations both travel through `client.Beta.Sessions.Events.Send`, so the repetition can be folded into one closure.

*Step 1: wrap the call.* The `Events` field of `anthropic.BetaSessionEventSendParams` is a slice of `anthropic.BetaManagedAgentsEventParamsUnion`. `Send` reports its error at the call, so the wrapper passes it up.

```go
send := func(e anthropic.BetaManagedAgentsEventParamsUnion) error {
    _, err := client.Beta.Sessions.Events.Send(ctx, session.ID, anthropic.BetaSessionEventSendParams{
        Events: []anthropic.BetaManagedAgentsEventParamsUnion{e},
    })
    return err
}
```

*Step 2: send a message.* Set `OfUserMessage`. The words go in `Content`, where each element's `OfText` points to a text block.

```go
err := send(anthropic.BetaManagedAgentsEventParamsUnion{
    OfUserMessage: &anthropic.BetaManagedAgentsUserMessageEventParams{
        Content: []anthropic.BetaManagedAgentsUserMessageEventParamsContentUnion{{
            OfText: &anthropic.BetaManagedAgentsTextBlockParam{Text: "Summarize the repo README"},
        }},
    },
})
```

*Step 3: answer a paused tool call.* Inside the stream loop, set `OfUserToolConfirmation`. Here `current` is the value from `stream.Current()` that reported the pause, and its own `ID` becomes `ToolUseID`. The variable `result` holds the allow or deny constant.

```go
err := send(anthropic.BetaManagedAgentsEventParamsUnion{
    OfUserToolConfirmation: &anthropic.BetaManagedAgentsUserToolConfirmationEventParams{
        ToolUseID: current.ID,
        Result:    result,
    },
})
```

*What stays separate.* Opening the stream does not fit the same wrapper shape. `client.Beta.Sessions.Events.StreamEvents(ctx, session.ID, anthropic.BetaSessionEventStreamParams{})` hands back just the SSE stream, with no accompanying error value. Its error is collected from `stream.Err()` after the `stream.Next()` loop has finished.